Within the Claude API, the Deployments API covers scheduled deployments for Claude Managed Agents: creating them, managing them and inspecting their run history. A scheduled deployment runs an agent on a recurring cron schedule. The feature is in beta under the header `managed-agents-2026-04-01`. In the Python SDK, creation sits in the `beta` namespace:

```python
deployment = client.beta.deployments.create(
    name="Weekly compliance scan",
    agent=agent.id,
    environment_id=environment.id,
    initial_events=[
        {
            "type": "user.message",
            "content": [{"type": "text", "text": "Run the weekly compliance scan."}],
        },
    ],
    schedule={"type": "cron", "expression": "0 20 * * 5", "timezone": "America/New_York"},
)
```